After adding a slide-editing extension to Claude, a freelance bookkeeper sees his Mac display a security prompt about access to his presentation software. He hesitates, unsure whether something has gone wrong or whether the request is expected.

The prompt is expected behavior for PowerPoint (By Anthropic), the extension that lets Claude work with Microsoft PowerPoint on macOS. The extension controls PowerPoint through AppleScript automation, which is the macOS mechanism it uses to drive the application. Before it accesses Microsoft PowerPoint, it requires the user's explicit permission, and that permission is collected through macOS security prompts. The order matters: permission comes first, and access to PowerPoint follows. If the bookkeeper wants Claude to create presentations, manage slides or edit their content, he grants permission at the macOS prompt. The choice to allow that access is his.